# Search wording in the /kb-article skill

The `/kb-article` skill belongs to the customer-support plugin in Anthropic's knowledge-work-plugins repository on GitHub. It has Claude draft knowledge base (KB) articles from resolved issues and common questions, and part of its guidance concerns the words that let a customer find an article through search.

## Keywords

Five practices make up the keyword guidance. An article includes exact error messages, because customers copy and paste error text into search. It uses customer language in place of internal terminology, so a writer puts "can't log in" where a support team might say "authentication failure". Common synonyms go in as well, with "delete/remove", "dashboard/home page" and "export/download" as the skill's examples. The overview, the short passage near the top that explains what the article covers, adds alternate phrasings that approach the same issue from different angles. Finally, the category and tags should match how customers think about the product.

## The first sentence

Every article starts with a sentence that restates the problem or task in plain language. The skill supplies a formula for four article types, with brackets marking what the writer fills in:

| Type | Opening sentence |
|---|---|
| How-to | "This guide shows you how to [accomplish X]." |
| Troubleshooting | "If you're seeing [symptom], this article explains how to fix it." |
| FAQ | "[Question in the customer's words]? Here's the answer." |
| Known issue | "Some users are experiencing [symptom]. Here's what we know and how to work around it." |

Two of the four formulas, troubleshooting and known issue, are built around the symptom. The how-to opening names the task, and the FAQ opening repeats the question as the customer would phrase it.